**What goes into the vector and BM25 indexes in contextual retrieval**

When a retrieval-augmented generation (RAG) pipeline uses contextual retrieval, its vector index and its keyword-ranking BM25 index both receive the same enriched text. That text is neither the bare chunk nor the snippet alone. Claude first writes a short snippet explaining where the chunk sits in the larger document, and the pipeline merges this snippet with the original chunk. The merged result is called a "contextualized chunk".